**Why an overdue Claude Desktop update hasn't restarted the app**

The deadline for a downloaded update has passed, yet Claude Desktop is still running the old version. Two situations can explain this. Claude may be in the middle of a task, or the update server may not be answering, and the app holds off in either case. It makes no difference whether an administrator shortened the 72-hour deadline with `autoUpdaterEnforcementHours` or left that key unset. These waits are built into Claude Desktop's enforced update restart.